A developer runs a help-desk assistant for a bicycle shop on the Claude API. Some customers ask about opening hours, while others describe a tangled warranty dispute. She has been writing code that guesses how hard each question is and assigns a reasoning allowance to match, and the guesses are often wrong.

Adaptive thinking removes that job. It is the Claude API setting for cases where the developer wants Claude to control when it thinks and how much. The request carries this parameter:

```
thinking: {type: "adaptive"}
```

With it set, Claude determines thinking depth separately for each request, so the opening-hours question and the warranty dispute each get their own judgment. There is no token budget to tune, which means her difficulty-guessing code has no number left to produce. Support for the parameter depends on the model, so she confirms that her chosen model accepts it.